**Connect storage** is how you connect a customer-owned bucket for Enterprise Frontier Safeguards (EFS), a beta feature. On Claude Platform, it is on the Data retention page of the Claude Console when **Organization** is selected at the top. Check that **Google Cloud Storage** can be selected under it. If it can't, contact your Anthropic account team before beginning the Google Cloud Storage setup.